Ramp, as its Claude marketplace listing describes it, works by having a user connect a Ramp account. With the account connected, the user can analyze spend and handle receipts, expenses, bills and more. The listing gives admins a further set of abilities: they can also manage approvals, cards and accounting across the company.